Running the software development lifecycle autonomously, and closing the loop in its Maintenance stage (Stage 6), depends on an agent that can work for long stretches without each edit being approved. Engineers then spend their attention on the artifacts a session leaves behind rather than on individual actions. Combined with worktrees, the same setup lets individuals and whole teams work in parallel. Anthropic attributes all of these effects to Claude Code's auto-accept mode in "The AI-native SDLC playbook."